`remote_session_not_deletable` is the error code on a `409` response from the Compliance API's session delete endpoint, which is in beta on the Enterprise plan with the API enabled. It means the API doesn't delete that session and left it as it was, as happens with a session that isn't a Claude Tag session. If the session was still starting, try again later. An organization with HIPAA readiness enabled should use a key restricted to that organization.